The cold-start-interview skill of the ai-governance-legal plugin, in Anthropic's claude-for-legal repository, explains what Claude should do with a model inventory, the company's list of what AI it is running and where. Claude notes every AI system in production and cross-references each one against whether an impact assessment was done for it. The skill sums up the outcome in four words: "Gaps are the backlog."